**Q: I've only just connected Steadybit to Claude and honestly I have no idea what I can do with it yet. Am I right that part of the plugin is meant for people in my position?**

Yes. The Steadybit plugin in the Claude marketplace includes a component called `get-started`, and its listing describes your situation: it is meant to get a user started with Steadybit right after they connect it. The listing gives other occasions for it as well, namely when someone asks to set up Steadybit, to try it or to get started with it, or asks what they can do with it. As described there, `get-started` finds out where the user stands.